**Q: I'm counting how often our Claude projects get opened, but I suspect some "views" are just people glancing at a summary. Is there a way to tell those apart?**

Check the `preview_only` field. In the Claude Compliance API feed, `GET /v1/compliance/activities`, a view of a Claude project is logged as a `claude_project_viewed` activity, with the project named in `claude_project_id`. The boolean `preview_only` tells you whether the view was limited to the project's summary metadata instead of the full project, so `true` marks the glances you want to separate out. The field is optional and nullable: some records may omit it or set it to null, and your counting logic needs a rule for those records as well as for `true` and `false`.